**How to ask for approval of a banana edit in the QuickDesign skill**

The QuickDesign skill, in the anthropics/claude-plugins-community repository, guides Claude through paid image and video generation. Its Gate 2 is a pause after a "banana edit" (an edited image from a Nano Banana model such as nano-banana-2) and before that image is used as a reference for Seedance 2.0 R2V, the reference-to-video model.

1. **Do not count an earlier "go" as approval.** A "yapalım", "go" or "proceed" that the user said about the plan authorizes the next concrete action, which is generating the edit. The rendered image still needs its own approval.

2. **Give the user something to open.** The message carries the file path, the public URL, or both when both exist. The user views the file in Finder, Preview or a browser and cannot see the inline render the agent inspected with the Read tool. A verbal description alone is never acceptable, and the skill calls this a hard requirement.

```
Path : /Users/enes/Downloads/funtle-seg1-edit.png
URL  : https://tempfile.aiquickdraw.com/vnp/220afa84...jpeg
```

3. **Choose the more durable URL.** R2, `library.quickdesign.io` and `ext.quickdesign.io` links are preferred because, according to the skill, they are stable, never expire and route via the QuickDesign CDN. The CLI's `storage_urls[0]` holds the R2 URL once storage upload has completed. Until then, a provider temp URL such as `tempfile.aiquickdraw.com` or `fal.media` serves as the fallback.

4. **Offer three outcomes.** The approval picker lists proceeding to Seedance R2V (recommended, about 480 credits), regenerating with tweaks (about 12 credits per retry), and cancelling the segment's edit to reuse the original source reference at no extra cost.